What the communication-style addendum does is mitigate hard-to-follow text from Claude Fable 5 in extended or agentic conversations, those with many tool calls or a large working context. The symptoms are dense arrow-chain shorthand, deep implementation detail, overly technical phrasing, and references to thinking the user never saw. The addendum, a passage added to the prompt, opens by setting two standards:

```text
Terse shorthand is fine between tool calls. Your final summary is different: it's for a reader who didn't see any of that.
```